After-the-response rescaling is the fallback for aligning Claude API coordinates with an image you could not resize yourself, such as one produced by an upstream system you can't modify. Claude's coordinates are pixel positions in the resized image it processed. First compute that resized size from the upload's width and height and the resolution-tier limits of the model you called. Then convert each returned point into normalized coordinates or a position on the original image. The method needs the uploaded image's pixel dimensions, so it does not apply to PDF uploads.